**Resumable Messages alongside tools, threads, batches and fallback**

Resumable Messages (Claude API beta, header `resumption-2026-10-08`) continue a paused assistant turn with a token, and they come with extra rules when paired with other features. One set covers tools, message threads and the Message Batches API. A separate set covers a refusal and server-side fallback, in which another model takes over a refused turn. As one example from the tool rules, a complete `tool_use` block from a paused response is sent back without a `tool_result`.